**Q: Claude Cookbook RAG guide: the embeddings run off my Anthropic key too, right? If not, which env var?**

No, the embeddings come from a separate provider with its own key. In the Claude Cookbook guide "Retrieval augmented generation" (published July 2, 2024), Voyage AI generates the embeddings through the `voyageai` Python library, and its key goes in the environment variable `VOYAGE_API_KEY`:

```python
import os
os.environ["VOYAGE_API_KEY"] = "VOYAGE KEY HERE"
```

Replace the placeholder text with your actual Voyage AI key. The guide's in-memory `VectorDB` class falls back to `os.getenv("VOYAGE_API_KEY")` when you don't pass it a key directly, then hands the value to `voyageai.Client`. Your Anthropic key lives in a different variable, `ANTHROPIC_API_KEY`, which the Claude client reads.